Two tools show that a client has discovered Zoom's Docs-specific MCP server: `get_file_content` and `create_file_with_content`. A developer running the preflight for the partner-built Zoom plugin looks for this pair in the client's list of visible tools. The expectation comes from the plugin's zoom-mcp runbook in Anthropic's knowledge-work-plugins repository, which applies it to the dedicated Zoom Docs server.